A last-resort handler around Claude API calls still lets a dropped stream through in the Python, TypeScript, and C# SDKs. For Python and TypeScript, the broad class that gathers error responses, stream error events, timeouts, and pre-response connection failures is `APIError`. Python code closes the gap with a second clause (`run_stream` is your own function):

```python
try:
    run_stream()
except anthropic.APIError:
    ...
except httpx2.TransportError:
    ...  # dropped or stalled stream
```

In C#, client timeouts also escape the catch-all, which is `AnthropicException`.